If Claude can still see your rewrite and the rules you agreed on, a good result doesn't show that the saved instructions work by themselves. Open an empty chat and, when memory is on, switch it off for that one chat ahead of the first message. Send a fresh example, such as another poorly written paragraph with a request to edit it for clarity. The only thing carried over is the skill, the written instructions Claude opens for matching jobs.